**Briefing: what the Litigation Counsel Plugin keeps on record**

*Subject:* retention and correction rules for `matters/`, the portfolio folder of the `litigation-legal` plugin in anthropics/claude-for-legal.

*The ledger is complete.* The file `matters/_log.yaml` has one row for each matter and includes closed matters alongside open ones. Skills can parse the file, and it serves as the source of truth for rollups, meaning status summaries across the portfolio.

*Closed matters are kept.* According to the plugin's `matters/_README.md`, a matter that has closed stays in the folder and is not to be deleted. The stated reason is that closed matters are "the training set for portfolio judgment."

*Filtering happens in the status command.* Closed matters are left out of active rollups by `/portfolio-status`, not by removal from the folder. The command has two forms to choose between:

```
/portfolio-status
/portfolio-status --all
```

The first form is the default and filters closed matters from active rollups. The second includes them.

*Wrong entries are kept too.* Every matter has an event log named `history.md`. When a past entry in it turns out to be wrong, the same guide directs counsel not to edit that entry. Counsel appends a new entry that references the old one and corrects it, so the log shows both the error and the fix. The guide holds that the record of a correction matters as much as the correction.